**`VERTEX_REGION_CLAUDE_5_6_OPUS` and `VERTEX_REGION_CLAUDE_5_6_SONNET`**

`VERTEX_REGION_CLAUDE_5_6_OPUS` and `VERTEX_REGION_CLAUDE_5_6_SONNET` are region variables for Opus 5.6 and Sonnet 5.6 when Claude Code runs on Google Cloud's Agent Platform. Version 2.1.354, released December 21, 2026, changed what happens when they are not set: the 5.6 models use the region that was set for 5.5. If that region lacks the 5.6 models, Claude Code stays on 5.5.